Step 2A.1, Device Classification, is the first step of the device research workflow in Anthropic's Clinical Trial Protocol skill (repository anthropics/healthcare). It tells Claude to query the FDA Product Classification Database for the device type given in the metadata and extract five items: the device class (I, II or III), the product code (for example "GEX"), the CFR regulation in the form 21 CFR XXX.XXXX, the special controls if the device is Class II, and the official classification name of the device.